The `job-lookup` component of Zapier for Home Services, a Claude marketplace plugin, searches a home service company's records through Zapier. It finds customers, jobs, quotes, estimates and invoices in Jobber, Housecall Pro, ServiceTitan or JobNimbus. Beyond finding records, it adds notes or updates status. The plugin's listing says that it also covers other tools, among them ServiceM8, Workiz and AccuLynx.